Priya runs marketing for a regional bakery chain. After a planning call she has two pages of scattered notes about a spring launch, and her team expects a proper brief and a few slides at the kickoff meeting.

Claude Cowork fits this job. Claude Academy describes it as a marketing use case called "Build a campaign brief", listed at about 10 minutes, which turns rough strategy notes into a formatted campaign brief and a short kickoff deck.

Priya puts her strategy notes, brief template and brand guidelines in one folder and gives Claude access to it in the Claude desktop app. She then asks Claude for a brief covering objective, audience, key message, channel plan, timeline and success metrics, plus a short deck built from that brief. Claude writes both files back to the same folder.